The unlink step of an organization move in Linked billing (Claude Platform OAuth, beta) is conditional: leave it out if the customer has already unlinked your app on their Linked platforms page. Once the other Claude organization is approved, replace the earlier `connection_id` with the new one, and store the new OAuth tokens if you use them. The profile reads **Linked** again through the other organization. The spend cap that the first organization had for your app doesn't carry over.